**Q: I've been filing tickets like "history mutated in chat.py, breaks Claude thinking." My lead says that's too thin. What's missing?**

You have the code site, which is one of four items. Preserved thinking on Claude models such as Claude Fable 5.2 invalidates reasoning that follows an edit to earlier history, and an audit should record the following for each confirmed edit:

1. The cause in the API's words, called the `pattern`.
2. The site in the code.
3. The traffic class it occurs on.
4. Whether the edit is deliberate or accidental.

The fourth item determines the fix. An accidental edit, such as an unneeded timestamp in the system prompt, is removed. A deliberate one, such as a compaction the product relies on, gets its append-only form, or is measured and decided on where none exists yet.